**Workspace keys, personal keys and service account keys in the Claude Console**

Workspace keys are a legacy type of API key in the Claude Console, and each one works only in the Workspace where it was created. Personal keys and service account keys have a choice of scope: either a single Workspace or the organization. A key scoped to the organization works in several Workspaces. A Workspace here means a collaborative space within a Console organization for separating API resources by use case.